**MCP Apps: what they are and how a host displays one**

An MCP server gives Claude tools to call through the Model Context Protocol. An MCP App adds something a person can see and operate: interactive UI, such as a chart or a map, that the MCP server renders inside a Claude conversation.

Two pieces on the server make up an MCP App. The first is a resource whose URI uses the `ui://` scheme, for example `ui://quickstart/dice`, and whose content is the HTML to render. The second is a field on the tool, `_meta.ui.resourceUri`, which holds that URI and so ties the tool to its view.

The host is the application that calls the tool. A host that supports MCP Apps follows three steps when it makes the call:

1. It reads `_meta.ui.resourceUri` on the tool.
2. It fetches the resource named there.
3. It renders the HTML in a sandboxed frame.

Some hosts don't render UI, so the tool result carries two forms of the answer. In the `roll_dice` tool of the MCP Apps quickstart, written in JavaScript, the handler returns this:

```js
return {
  content: [{ type: 'text', text: `Rolled ${count}d${sides}: [${rolls.join(', ')}] total=${total}` }],
  structuredContent: { sides, count, rolls, total },
};
```

The UI draws the dice from `structuredContent`. The `content` text remains for the hosts that show no UI.

Local testing covers only part of this flow. From the command line, a developer can confirm that the server advertises its UI in the way an MCP Apps host expects. Watching the UI render is a separate step, and it needs the server hosted somewhere Claude can reach it.